**How to read Claude's reasoning with the Anthropic PHP SDK**

Extended thinking lets Claude reason before it answers. For Claude 4.6+ models, the recommended mode is adaptive thinking, in which Claude decides dynamically when to think and how much. That recommendation covers Fable and Mythos 5/5.1/5.2, Opus 4.6+ and Sonnet 4.6+.

First, pass a `thinking:` argument to `$client->messages->create()`. Include `'display' => 'summarized'` if you want to see the reasoning, because on Fable 5/5.1/5.2, Mythos 5/5.1/5.2, Opus 4.7+ and Sonnet 5+ the display default is omitted and the thinking text arrives empty.

```php
use Anthropic\Client;
use Anthropic\Messages\ThinkingBlock;

$client = new Client();

$message = $client->messages->create(
    model: 'claude-opus-5-6',
    maxTokens: 16000,
    thinking: ['type' => 'adaptive', 'display' => 'summarized'],
    messages: [
        ['role' => 'user', 'content' => 'Solve: 27 * 453'],
    ],
);
```

Second, loop over the response. `$message->content` is an array of blocks of different types, and any `ThinkingBlock` objects come ahead of the `TextBlock` that holds the answer. Branch on the type so that each block is read through the right property:

```php
foreach ($message->content as $block) {
    if ($block instanceof ThinkingBlock) {
        echo "Thinking:\n{$block->thinking}\n\n";
    } elseif ($block->type === 'text') {
        echo "Answer: {$block->text}\n";
    }
}
```

The reasoning is in `$block->thinking`, and the answer is in `$block->text`. Since the reasoning precedes the answer, this loop prints the summary of the multiplication first and the result afterward.